**Check pinned regions before leaving the Claude API**

Moving a self-hosted Claude Managed Agents server from `anthropic` to, say, `vertex` silently ends region pinning for existing agents. They keep working and their region is still shown, yet it no longer has any effect, so first confirm that the new provider operates in the region those agents pin. Requests that try to set a region are refused on every provider except `anthropic`. The field involved is `inference_geo`, written `inferenceGeo` in the Java and PHP SDKs and `InferenceGeo` in C# and Go.